Enterprise Frontier Safeguards, Anthropic's misuse-detection safeguards for enterprises, will have as one key tenet of its architecture the ability for KPMG to retain data in cloud infrastructure that KPMG controls, according to KPMG US Vice Chair Todd Lohr in November 2026. Lohr expected that, where KPMG has regulated or highly sensitive data, having these safeguards built in will allow the firm to confidently accelerate AI deployment across highly regulated and sensitive client engagements.